Six months after launch, a logistics company's AI reporting assistant starts giving delivery figures that look plausible but are slightly off. Nobody touched the assistant, though the business did change what counts as a late shipment.

Anthropic's article "How Anthropic enables self-service data analytics with Claude" (June 3, 2026) calls this kind of failure "data staleness". Data sources, business definitions and schemas change constantly, the authors write, so assets and agent knowledge go stale and start returning subtly wrong answers. It is one of three failure modes that they say cause an overwhelming majority of inaccurate responses. Anthropic counters it with maintenance and validation processes that keep things current as the business changes, and its first defense is the repo that defines the canonical models, the natural place to enforce that they stay current.